The `x-mcp-header` extension, defined in SEP-2243 (created 2026-02-04) for the Model Context Protocol's Streamable HTTP transport, tells clients to mirror a tool parameter into an HTTP header. It is written directly within the JSON Schema of the property to be mirrored, and not in a separate metadata field outside the schema. The SEP calls this advantage co-location: the header mapping is defined alongside the property it affects, which makes the mirrored parameter immediately clear. SEP-2243 preserves the accepted design, while authoritative requirements are in the current specification.